**`stop_details` type `pause_turn`**

In the beta Claude Messages API, a `stop_details` object with `type: "pause_turn"` (the `BetaPauseStopDetails` object) reports that the server paused the turn. The caller is responsible for continuing it: send the request again, with the paused response's content placed at the end of `messages` in an `assistant` message. That follow-up request has one more requirement. It must either include the resumption token or disable `resumption`. The object's own `resumption` field says whether this stop has a token to send.